**Sharing a Claude agent in Notion: all-or-nothing access?**

It isn't all-or-nothing. Notion's External Agents feature, built on Claude Managed Agents, has several different access permissions, according to Notion product manager Eric Liu. In a Q&A with Anthropic he named three kinds: some people will only be able to chat with an agent, some people can trigger it, and some people can edit it. These permissions sit on top of a locked-down default, since each agent begins private and has to be shared explicitly.